Content that a user removed from a design or slide deck in Claude Desktop on third-party (3P) may still be on disk, since the app keeps files from as many as 20 of the newest saves per design or deck. From version 20.10192.0, it also keeps that many saves for every design system that a user added on the computer. Designs, decks, their comments, and those design systems are all in `typed-artifacts/` under the application-data directory.